**Tracing why Claude Code demands a sandbox on an SSH host**

An administrator who wants to know why Claude Code refuses to start without a sandbox in a Claude Desktop SSH remote session has two settings to trace. One may come from a policy helper's output, a gateway's `code` settings, server-managed settings, or the Claude Code settings on the host itself, and its name is `sandbox.failIfUnavailable`. The other belongs to the organization's own configuration and imposes the requirement when its value is `refuse`; that setting is `sshHostSandboxUnavailable`.